# Design note: moving from the example plugin to one worth listing

Our team built the `expense-reports` plugin from the Claude plugin quickstart to learn the format. A plugin packages skills, MCP connectors, commands, and agents in one folder. This note records how we will reach a listing in Anthropic's directory.

**We won't submit the example.** It is a small demonstration, while the directory exists for plugins that other people will use. The directory also refuses any name already listed by another organization. We will follow the same steps to build a plugin with our own name, skills, and connector.

**The name is visible to users.** People install and refer to a plugin by its `name`, and a Claude Code session shows each skill as `/<plugin-name>:<skill-name>`. The example's `file-expense` skill appeared as `/expense-reports:file-expense`. Our name will be lowercase words joined by hyphens, specific to our product, and unchanged after release.

**We will measure the plugin's effect.** With `claude plugin eval` in Claude Code, we can write eval cases and set the plugin's results beside those of a run without it.

**Submission happens in the developer portal.** After the plugin validates and is pushed to a public GitHub repository, one of us goes to claude.ai/directory/manage, selects **Submit new**, and picks **Plugin bundle**. Submitting is subject to plan and role requirements, so we need to confirm who on the team qualifies.

**Our server is submitted as well.** The plugin's `.mcp.json` will point at a remote MCP server that we run. In that case the server also goes to the directory, as a connector.